Auto mode in the Code tab of Claude Desktop on Windows was improved for third-party (3P) deployments in v20.3155.1 (2026-12-24). Its safety check began to decide on deletes in Git Bash that don't spell out what they remove, such as this one:

```bash
cd out && rm -rf *
```

Claude used to refuse these deletes. It still refuses them where a deny or ask rule covers files or Bash commands.